**Where on my laptop does Claude Code store its prompt cache?**

It isn't stored locally. Prompt caching happens server-side, inside whatever infrastructure serves your model, and that depends on how you authenticate:

- **API key, Claude subscription or Claude Platform on AWS:** Anthropic's infrastructure holds the cache, reached through the Claude API.
- **Amazon Bedrock or Google Cloud's Agent Platform:** your cloud provider's serving infrastructure holds it.

Note that Claude Platform on AWS and Amazon Bedrock fall in different groups. Regardless of location, cache entries don't last indefinitely; they expire after a period of inactivity.